# Decision Guide: Which Tunnel Endpoints to Use, and When to Archive

Teams that manage MCP tunnels through the Claude API face two choices: which family of endpoints to call, and whether a given tunnel should be archived.

**Which endpoints?**

The Claude Tunnels API, with paths such as `/v1/tunnels/{tunnel_id}/archive`, supersedes the older Admin API endpoints found at `/v1/organizations/tunnels`.

- *Writing new tunnel code:* the Tunnels API is the successor, so it is the one to target.
- *Maintaining code that calls `/v1/organizations/tunnels`:* those Admin API endpoints stay available for a migration window, which gives time to move over.
- *Needing a stable interface:* weigh the status of the Tunnels API. It is a research preview, and it can change with no deprecation period. Calls to it need the header `anthropic-beta: mcp-tunnels-2026-06-22`.

**Should this tunnel be archived?**

The Archive Tunnel call, `POST /v1/tunnels/{tunnel_id}/archive`, is final. Two questions settle most cases.

1. *Will the hostname be wanted again?* If so, do not archive. Archival retires the hostname, and it is never re-allocated.
2. *Is the tunnel only being paused?* Archiving does not suit a temporary stop, because the operation is irreversible.

A team that has finished with a tunnel and has no further use for its hostname can archive it. A team that expects to return to the same hostname next month should leave the tunnel unarchived, since the name cannot be obtained a second time.